**Briefing: Anthropic's webinar on Claude for Excel and Claude for PowerPoint**

"How to transform work with Claude for Excel and Claude for PowerPoint" is an Anthropic webinar offered on demand. It shows how Claude is used in Excel and PowerPoint, and customers from leading financial firms take part. Two speakers are featured:

- Endri Mani, Managing Director & Head of Commercial Innovation at RBC Capital Markets
- Mikkel Krenchel, SVP and Co-Head of Generative AI Business Strategy and Transformation at D.E. Shaw

**Anthropic's main claim.** In presenting the webinar, Anthropic pointed to a set of significant new improvements and gave four examples: Claude Opus 4.6, Cowork, Claude for Excel and Claude for PowerPoint. With improvements such as these, Anthropic said, Claude had become purpose-built for the workflows that matter most to finance analysts, consultants and many others.

**What Anthropic says users can produce.** According to Anthropic, anyone can now start from raw data and build polished, publication-ready outputs, with Claude acting as a strong thinking partner. The claim becomes more concrete for the two applications in the title. Claude in Excel and PowerPoint, Anthropic says, helps people deliver workbooks and slides of publication quality "in hours, not weeks." That phrase is Anthropic's own description of the time involved.